**Q: Kotlin MCP tool, argument missing. How do I signal failure?**

Return early from the handler with a `CallToolResult` that has `isError = true` and a `TextContent` message saying what went wrong. In the Model Context Protocol (MCP) Kotlin SDK the handler is the trailing lambda of `server.addTool`, so the early exit uses the labeled form `return@addTool`. It pairs well with Kotlin's `?:` operator when you read an argument that may be null:

```kotlin
val state = request.arguments?.get("state")?.jsonPrimitive?.content
    ?: return@addTool CallToolResult(
        content = listOf(TextContent("The 'state' parameter is required.")),
        isError = true,
    )
```

If `state` is absent, the tool stops there and reports the error. Otherwise the handler continues with a non-null `state`. This code is written for kotlin-sdk 0.16.0.